Someone shopping for a product may ask Claude how to buy it cheaper, or whether any coupons, cashback, rewards, sales, hot deals or discounts apply. The same person might ask about value for money, a price comparison, the current price or the lowest price. These are the situations that the Claude marketplace listing for Paybooc gives as the ones in which that plugin is to be used.